The caller-address check on IP allowlist writes in the Claude Admin API (beta) confirms one thing: that the new list still includes the address sending the request. It runs only while the allowlist is on, and it is skipped while the allowlist is off. It doesn't confirm that the ranges used by other people or systems remain. An enabled allowlist also requires that calls managing it come from a listed address, and IPv4 and IPv6 each need a range of their own.